A warehouse supervisor wants a Zoom bot to show a shipment summary as labelled details, with each label next to its value, so that staff can scan it quickly.

For key-value data, the chatbot example in the Zoom plugin, a partner-built Claude plugin in the anthropics/knowledge-work-plugins repository, uses a body element of `type: 'fields'`. The `sendMessageWithFields` helper in `utils/chatbot.js` builds it:

```javascript
async function sendMessageWithFields(toJid, accountId, options) {
  const { title, fields } = options;

  return sendChatbotMessage(toJid, accountId, {
    head: {
      text: title
    },
    body: [
      {
        type: 'fields',
        items: fields.map(field => ({
          key: field.key,
          value: field.value
        }))
      }
    ]
  });
}
```

The caller passes a `title` and a `fields` array in `options`. The title goes into `head`, and every field becomes an entry in `items` with a `key` and a `value`. The `sendChatbotMessage` function then posts the content to Zoom.